**Where identity, tools, and instructions go for a Claude Code subagent**

To tell Claude Code what a specialized worker is called, when to use it, and which tools it gets, you write YAML fields at the top of a Markdown file, enclosed by `---` lines, with tools separated by commas. The instructions go below as the body. Together they form a subagent definition. Anthropic's debugger example, whose opening appears here, omits `model`, which only some examples set, and ends its `description` with a delegation cue:

```markdown
---
name: debugger
description: Debugging specialist for errors, test failures, and unexpected behavior. Use proactively when encountering any issues.
tools: Read, Edit, Bash, Grep, Glob
---

You are an expert debugger specializing in root cause analysis.
```